**Where to look for what in the Claude apps gateway Terraform example for AWS**

To supply values for a deployment of Claude apps gateway on AWS with Terraform, an operator edits a `terraform.tfvars` file copied from `terraform.tfvars.example`:

```bash
cp terraform.tfvars.example terraform.tfvars   # edit it
```

The full set of inputs, defaulting to the same values as `setup.sh`, is in `variables.tf`. Anyone who needs the load balancer's DNS name and zone ID, the image, the roles or the database endpoint finds them in `outputs.tf`. Resource definitions sit in `main.tf`, and the pins for the aws and random providers sit in `versions.tf`. All five files belong to `examples/gateway/aws/terraform` in anthropics/claude-code.